**Forum thread: "Tools and caching both broke when I added budget_tokens"**

**Question.** My recipe-scaling bot calls Claude Opus 4.5 on the Messages API. I added `thinking={"type": "enabled", "budget_tokens": 8000}` and now see four problems. Requests that force my conversion tool fail. There is no thinking between tool calls. My cache warm-up request with `max_tokens` at 0 doesn't work with the budget. And cached messages miss whenever I raise the budget for a harder follow-up.

**Accepted answer.** All four are known properties of extended thinking, the deprecated mode that `"enabled"` plus `budget_tokens` turns on.

1. Forced tool calls return an error while extended thinking is on. A request can't have both, so drop the forcing or drop the budget.
2. Thinking between tool calls requires a beta under extended thinking. Without it, Claude Opus 4.5 thinks at the start of the assistant turn and not between the calls.
3. Cache pre-warming is incompatible. A request whose `max_tokens` is 0 can't include a budget, which has to be at least 1,024 and below `max_tokens`.
4. Cached messages miss when the budget differs from one request to the next. Choose one value when the conversation begins and send it on every turn.

**Follow-up from the asker.** Should I be using this mode at all?

**Reply.** Only in two situations. One is that you need thinking from a model that rejects adaptive thinking. The other is that you are keeping alive code that already sets a budget until you can migrate it. You just added yours, so the second doesn't describe you. Check whether your model accepts adaptive thinking, and use that if it does.